**Model Context Protocol (MCP) in Claude Code**

The Model Context Protocol, abbreviated MCP, extends Claude Code with tools that are not part of its built-in set. Through MCP, Claude Code can do things such as search an issue tracker, query a database, or control a web browser. Each of these added tools is supplied by an MCP server. A server can be a program running on your own machine, or it can be a hosted service that Claude Code connects to.